A developer maintaining a travel-booking server for the Model Context Protocol (MCP) opens her logs and finds that a request with a departure date in the past came back with nothing more than a numeric code and two words. She wants to know whether that is the shape a rejection should take.

What she is looking at is the "before" behavior in MCP proposal SEP-1303 (created 2025-08-05, status Final). There, a `tools/call` request to `book_flight` with a past `departureDate` is refused with a Protocol Error, a standard JSON-RPC error response:

```typescript
response: {
  ...
  error: {
    code: -32602,
    message: "Invalid params"
  }
}
```

SEP-1303 proposes replacing this with a Tool Execution Error, a tool result carrying `isError: true`. The SEP is kept as a historical record of the accepted design, so she should confirm current requirements in the current MCP specification and its changelog.